Moving a chart into a slide deck usually involves copy-paste friction. Anthropic says a user can instead move the chart directly into the presentation, because Claude is able to open and edit in Excel and PowerPoint and pass context between the two apps. A demonstration of this cross-app capability within an end-to-end workflow appears in the on-demand Anthropic webinar titled "Best Practices: Claude for Excel and Claude for PowerPoint," whose page makes the claim.